# Design note: one MCP entry for Windows, macOS and Linux

**Goal.** Ship a single local (`stdio`) server through `managedMcpServers` in Claude Desktop on 3P to a fleet with mixed operating systems and mixed app versions.

**Mechanism.** `platformOverrides` holds per-system settings under `win32` (Windows), `darwin` (macOS) and `linux`. On a matching system each setting replaces the entry's own, and anything left out keeps the entry's value. Lists and maps are swapped whole, not merged, so an overridden `args` must be complete. A local entry may repeat `command`, `args`, `env`, `envHelper` and `envHelperArgs`. A remote or web search entry may repeat `headersHelper` and `headersHelperArgs`, and should override `headersHelper` only when the entry sets it too.

**Decision.** The Windows values stay in the entry itself until all devices are updated. Older versions ignore `platformOverrides` and fall back on the entry's values, and both they and some later versions drop a local entry that lacks its own `command`.

```json
"name": "build-tools",
"command": "C:\\Acme\\build-mcp.exe",
"platformOverrides": {
  "darwin": { "command": "/opt/acme/build-mcp" },
  "linux": { "command": "/opt/acme/build-mcp" }
}
```

**Risk.** A mistake under any one system drops the server on all of them.

**Remote entries in the same fleet.** Version skew affects header helpers too. A version that doesn't know `headersHelperArgs` runs the script with no arguments, so each script should fail when an argument it needs is missing.

**Delivery.** `headersHelper` and `headersHelperArgs` require consent. When a bootstrap server delivers them, they apply only after the user approves, unless machine-scoped device management set that server's address; `trustBootstrapDelivery` overrides that default. Values set in an MDM profile, the local configuration file or the Enterprise Admin Console need no approval.